**Pausing a background run until someone replies**

Lena's chat bot starts Claude Code as a subprocess and reads its JSON output. When Claude needs to ask something, there is no terminal to answer in, and her colleague may reply hours later.

The `"defer"` decision of a `PreToolUse` hook is meant for this. It serves integrations that run `claude -p` as a subprocess, such as an Agent SDK app or a custom UI. The calling process pauses Claude at a tool call, collects input through its own interface, and resumes where it left off. `AskUserQuestion` is the typical case, and a `-p` run offers it only with a permission host.

```json
{
  "hookSpecificOutput": {
    "hookEventName": "PreToolUse",
    "permissionDecision": "defer"
  }
}
```

Testing by hand would mislead her. In the main conversation of an interactive terminal session, a deferred call goes through the normal permission flow instead.